# How Claude Code handles oversized images, and what `Unable to resize image` means

When you attach a large image in Claude Code, you usually do not have to shrink it yourself. Claude Code downscales it automatically before the request goes to the Claude API. An error that starts with `Unable to resize image` tells you that this step failed: the image could not be decoded, or could not be reduced enough to fit the API limits. The error applies in the CLI, the Desktop app and cloud sessions.

The text after the prefix gives the reason, and the fix depends on it.

One variant says that image processing is unavailable and that dimensions could not be read from the file header. Convert the file to PNG, JPEG, GIF or WebP and attach it again. These four formats help because Claude Code can confirm their width and height from the header alone, with no need to decode the picture.

A second group of variants reports a limit:

```text
Unable to resize image — dimensions exceed the 2000x2000px limit and image processing failed. Please resize the image to reduce its pixel dimensions.
```

Here you do the reduction yourself. Resize or recompress the image so that it falls under the stated limit, and then attach it. Read the number from your own message, because it is not fixed: one error may say `2000x2000px` and another `2576x2576px`.

Two more variants point at the file itself. If the pixels could not be decoded, because the file may be damaged or use an unreadable encoding, and the image is over the API limit, re-save it as a PNG or JPEG. If the file is incomplete, damaged or 0 pixels wide or high, read it again later when something is still writing it, and otherwise get a new copy.